**A while ago I pasted an environment key into `cma-server-admin` where it wanted an ID. Won't upgrading self-hosted Claude Managed Agents take care of that?**

It won't. A secret that an earlier release exposed remains valid until you replace it. When `cma-server-admin` was given an environment key in place of an ID, the key might have ended up in the server log.

Search your logs for environment keys, which look like `sk-ant-oat01-...`, and replace every one that turns up. There's no need to wait for the upgrade, because this case can be fixed beforehand.